**Glossary: the vocabulary of URL validation in Claude's web fetch tool**

Web fetch is a server-side tool on Claude Platform that retrieves webpages and PDFs. These terms describe how it decides whether a URL is eligible.

**Prior context.** As a security measure, the tool retrieves a URL only if it has already shown up in the conversation through an allowed source. A URL with no earlier appearance produces the error code `url_not_in_prior_context`.

**Allowed source.** There are three: user messages, results of client-side tools (tools your application runs), and results of earlier web search or web fetch calls.

**Non-source.** This is content that cannot make a URL eligible by itself: text that Claude wrote, the system prompt, and results from other server-side tools such as code execution, the MCP connector or tool search. A URL placed in the system prompt needs a second appearance in a user message.

**`url_sources`.** This optional parameter on the tool definition turns sources off or narrows them. Its keys are `user_input`, `client_tool_results` and `server_tool_results`, and each starts at `{"type": "all"}`. It is accepted by `web_fetch_20250910`, `web_fetch_20260209`, `web_fetch_20260309` and `web_fetch_20260318`.

**Filter.** An `"only"` or `"except"` value lists tools by name. The two tool-result keys accept filters in addition to `"all"` and `"none"`. The `user_input` key accepts `"all"` or `"none"` and nothing else.

**Later-added tool.** A tool that joins the `tools` array after a filter was written counts as a source under `"except"` and does not count under `"only"`. That makes `"only"` the tighter option for a growing toolset.

**Excluded source.** This is an allowed source that `url_sources` has switched off or filtered out. A URL seen only there fails with `url_not_in_prior_context`, so the code alone does not reveal whether the URL was filtered or never present.